Keeping marketers in control while leaving developers unblocked is the stated aim of one headless content management system that appears in the Claude marketplace on claude.com. Its listing says the product was built for teams that want both of those things. The product is Agility CMS, and the listing that makes this claim is the page for its connector, an MCP server that lets AI assistants work with a user's Agility instances.